**Q: Where does the math-proof siege skill look for its bookkeeping script, and what if the path placeholder is empty?**

The bookkeeping script of /math-proof:siege in Claude Code is scripts/ledger.py in the skill's own folder, run as:

```
python3 ${CLAUDE_SKILL_DIR}/scripts/ledger.py
```

If that placeholder was not filled in, meaning the path before /scripts does not exist, the skill falls back to `${CLAUDE_PLUGIN_ROOT}/skills/siege/scripts/ledger.py`. If that one is unfilled too, it tells Claude to Glob for `**/skills/siege/scripts/ledger.py` under ~/.claude and use the absolute path found, taking the newest match if there are several. In every case the script path is quoted in the command when it contains spaces.